**My understanding is that a Claude login alone won't get the MCPJam connector working, and I need something on the MCPJam side too. Is that right?**

That's right. The MCPJam connector for Claude has two prerequisites: an MCPJam account and access to an MCPJam project. An account without project access does not meet the requirement, since both are needed. The connector's role is to link Claude to your MCPJam projects, and what it works with are the hosted resources of those projects, such as saved MCP servers, evaluation suites and evaluation results. Before you add MCPJam to Claude from the marketplace, check that you have an account and that it can reach at least one project.